**How many models can I use for refusal retries?**

*QA engineer building a test matrix:* I need to cover every Claude model supported for retrying a refused request on another model. How many rows, and what are the IDs?

*Answer:* Twelve, across five families:

| Family | Model IDs |
|---|---|
| Haiku | `claude-haiku-5-5` |
| Sonnet | `claude-sonnet-5-5`, `claude-sonnet-5-6` |
| Opus | `claude-opus-5`, `claude-opus-5-5`, `claude-opus-5-6` |
| Fable | `claude-fable-5`, `claude-fable-5-1`, `claude-fable-5-2` |
| Mythos | `claude-mythos-5`, `claude-mythos-5-1`, `claude-mythos-5-2` |

The pattern under test is detecting `stop_reason: "refusal"` in your own code and sending the request to a second model. Remember that the second model validates the request as usual, so each test request needs settings that fit it. Claude Haiku 5.5 deserves a case of its own because it has no server-side fallback.